A manager who wants Claude Code spending per developer has two routes on Claude Platform. For estimated costs per user together with productivity metrics, there is the Claude Code Analytics API. For a per-user cost breakdown, send the parameters below to a cost endpoint, switching the grouping to `api_key_id` when the split should be per API key instead.

```text
products[]=claude_code&group_by[]=actor
```

The cost endpoint that accepts this query belongs to the Usage and Cost Analytics API, which is in beta.